**Stable-entry SEP: required contents**

The Extensions Track SEP that takes a Model Context Protocol extension to Stable has mandatory contents under SEP-3392 (created 2026-09-25). It MUST:

* link the Beta SEP and the extension's location;
* show real use through the known-implementations list, the public list that maintainers SHOULD keep during Beta;
* show two independent implementations that interoperate, at least one client-side and one server-side;
* carry a conformance scenario that meets SEP-2484's requirements for a Standards Track SEP.

The conformance scenario is waived only when the extension has no observable protocol behavior.